**A wildcard entry stops working when its organization changes name**

Imagine the GitHub organization `acme` becomes `acme-labs`, while your saved write access list for a Claude Tag Bundle still looks like this:

```json
{"repositories": ["acme/*"]}
```

Error handling that watches only for `repository_renamed` misses this failure, because that error covers renamed repositories and not renamed organizations. Provided no other connected GitHub organization has taken `acme`, the beta Claude Tag API (Claude Enterprise organizations only) answers the outdated wildcard with `repository_not_available`.